**`model` is not conversation content**

`model` in a Claude API request can take a new value without that counting as an edit. In preserved thinking, the prefix check verifies that the conversation before a replayed `thinking` block is unchanged, and the `model` field is not part of the conversation record. A model switch by itself consequently never fails the prefix check. The switch is assessed by a different test, the model check, which decides whether the new model can read the block at all.